Restricting an agent to exactly the directories and network hosts a developer chooses, with no container to spin up and manage, is the purpose of a tool Anthropic released alongside its Claude Code sandboxing update. Its reach is wider than Claude Code itself, since arbitrary processes, agents and MCP servers can all be confined with it. The tool is Anthropic's sandbox runtime, made available as an open source research preview on October 8, 2025.